Preventing accidental activation in production is why Anthropic's prior-auth skill (anthropics/healthcare) demands two matches before it bypasses provider lookup. A recognized demo NPI alone is not enough: unless the member ID also matches the sample data, Claude handles the number as a real NPI and performs the usual NPPES lookup. With both matches, that one lookup is skipped, placeholder provider details are used and `provider_verified = True` is set. ICD-10 validation and the CMS Coverage policy search go ahead regardless, and every MCP server must remain connected. The skill calls this demo mode.